**Short pages in the Compliance API activity feed**

A pagination loop that stops as soon as a page contains fewer activities than the requested `limit` can end too early on the Claude API's `GET /v1/compliance/activities`. This endpoint may return a short page in the middle of the list, with further pages still to come. The correct stopping condition ignores page size: fetch another page whenever the response reports `true`, and finish only when it reports `false`, in the field `has_more`.